Once caching is on, a Claude API bill can still shrink by sending fewer tokens. Anthropic's small triage agent lost another 21% to 26% of its cost that way, through input trimming. Tool definitions are a second place to cut: savings reached 20% when a GitHub MCP server's toolset was deferred and 45% when 500 definitions were attached. The lever behind those two figures is tool search, which costs no quality for tools the task never calls on. Latency stayed neutral for both levers.